Before restructuring a large sales table, a database administrator wants two things: compressed files of its contents in a cloud bucket, and a second copy kept inside the warehouse.

The bigquery-api skill in claude-tag-plugins describes a BigQuery job type for each. An `extract` job exports a table to GCS, the storage addressed by `gs://` URIs, using `sourceTable`, `destinationUris`, `destinationFormat` and `compression` (`GZIP` or `NONE`). A `*` in the URI produces sharded output, split across files:

```json
"destinationUris": ["gs://bucket/prefix-*.csv"],
"compression": "GZIP"
```

A `copy` job goes from table to table. Its key fields are `sourceTable` or `sourceTables[]`, `destinationTable`, `writeDisposition` and `operationType`, which is `COPY`, `SNAPSHOT`, `RESTORE` or `CLONE`.

Because a job sets exactly one type in its `configuration`, she submits two jobs.